**Q: I'm about to dig into a broken Zoom meeting embed in my React Native app. Is there a short checklist somewhere in Claude's Zoom plugin that I should run first?**

Yes. The partner-built Zoom plugin for Claude includes a document titled "Meeting SDK React Native 5-Minute Preflight Runbook". It is a file named `RUNBOOK.md` in the GitHub repository anthropics/knowledge-work-plugins, inside the folder `partner-built/zoom-plugin/skills/meeting-sdk/react-native/`. Its stated purpose is to be used before deep debugging, so it belongs at the start of an investigation into a Zoom Meeting SDK integration built with React Native. It covers basics such as credentials, call order and listener handling before you commit to a longer investigation.